A user who looks for a way to share a slide deck or a wireframe with a colleague inside Claude Desktop on third-party (3P) won't find one, because sharing with other users isn't offered for these artifacts. Connectors are also out of reach: neither a design nor a deck can use them. Both limits belong to Design and Slides, the features through which Claude makes designs and decks that users then edit in the artifact.